For a family matter, a law school clinic's intake questions address the relationship involved, children, and safety, along with any orders that already exist and the timeline. Those subjects make up one practice-area template in Anthropic's Claude for Law School Clinics plugin. The template supports the `/client-intake` skill and is stored under the filename `family.md`.